**Per-user configuration for the Claude Office add-in**

Giving individual users their own provider keys, MCP server list (`mcp_servers`) or `skills` in the Claude Office add-in is done through an endpoint that the customer hosts over HTTPS. When the add-in starts, it requests JSON for the current user from that address, and whatever comes back takes precedence over the manifest for that person. The address is requested precisely as the admin wrote it. In the add-in manifest, this bootstrap endpoint is set with the key `bootstrap_url`.